Before rolling Claude Code out to a support-tools team, administrator Bertrand wants to decide which tools it may use, which files it may touch and which websites it may reach. His first idea is to deny tools one by one until only a short approved list remains.

Permissions are the right instrument. In Claude Code, permissions govern tool use along with access to files and domains, and they apply to Bash, Read, Edit, WebFetch, MCP and other tools. Rules can pre-approve an action, deny it or require approval, so Bertrand can write them for shell commands, file reads, edits, web fetches and MCP tools alike.

One tool resists his list. A deny rule or an ask rule can't block `EndConversation` while any other tool remains, so it stays available as long as he leaves at least one other tool in place.